Marine forecasts at a weather service are drafted by Claude Fable 5.1, using about 100 million input tokens and 20 million output tokens a month. A manager asks for lower spending without a rebuild.

Claude Fable 5.2 fits. It costs $8 USD per million input tokens and $40 USD per million output tokens, against $10 USD and $50 USD. At the same token counts, $2,000 becomes $1,600. Migration is mostly drop-in: the API surface, always-on adaptive thinking, the forced tool choice restriction, and the data retention requirement all match Claude Fable 5.1.

Four changes can break code:

- Failing the prefix check, which catches edits to earlier turns, returns a 400 error.
- Claude Fable 5.1 can't read Claude Fable 5.2's thinking blocks.
- `computer_20251124` returns a 400 error except on Amazon Bedrock.
- With the advisor tool (beta), a Claude Fable 5.2 executor accepts only Claude Fable 5.2 or Claude Mythos 5.2 advisors.